A first-year associate is asked to review how a dental-clinic chain owned by his fund is doing. He has the monthly financials saved on his laptop, but he isn't sure what he has to type to get the review started, or what happens if he types nothing extra.

The `portfolio` command in the private-equity plugin of Anthropic's anthropics/financial-services repository on GitHub declares its expected input in its front matter:

```yaml
description: Review portfolio company performance
argument-hint: "[company name or path to financial package]"
```

He can pass either the company's name or the path to the financial package. The command instructs Claude to use a company name or file if one is provided. If neither is given, it instructs Claude to ask the user for the portfolio company and its financial data. Since the associate already has the file, he can supply its path as the argument.